Text imported from another AI provider is processed by Claude, which extracts the key information and saves it as separate items. In the legacy memory experience, still in place for a small number of Team and Enterprise organizations, these items are called memory edits. Since imports are experimental and some memories may not be incorporated, you may want to see what was stored, and the control for reviewing them is "Manage edits".